# How to check error-handling code against a single failed attempt in PHP

When you want to see what your `catch` blocks do with a failed Claude API call, the automatic retries of the Anthropic PHP SDK add extra attempts first. By default the SDK makes up to three attempts (the original plus two retries) for 408 Request Timeout, 409 Conflict, 429 Too Many Requests, 5xx server errors, timeouts and connection errors.

**Step 1: turn retries off.** The `maxRetries` request option controls the count, and a value of 0 on the client disables retries for every request that it sends.

**Step 2: catch the narrower class first.** `Anthropic\Core\Exceptions\APIConnectionException` covers connections that failed or timed out. Its `getPrevious()` method returns the underlying exception, or `null` when none exists, so the code has to allow for both results.

**Step 3: catch the parent class.** Whether the SDK cannot connect or the API answers with a 4xx or 5xx error, the thrown object is a subclass of `Anthropic\Core\Exceptions\APIException`.

```php
use Anthropic\Core\Exceptions\APIConnectionException;
use Anthropic\Core\Exceptions\APIException;
use Anthropic\Messages\Model;
use Anthropic\RequestOptions;

$client = new Client(requestOptions: RequestOptions::with(maxRetries: 0));

try {
    $message = $client->messages->create(
        maxTokens: 1024,
        messages: [['role' => 'user', 'content' => 'Hello, Claude']],
        model: Model::CLAUDE_OPUS_5_6,
    );
} catch (APIConnectionException $e) {
    $cause = $e->getPrevious();
    echo $cause === null ? 'No underlying exception' : $cause->getMessage();
} catch (APIException $e) {
    echo $e->getMessage();
}
```

**Step 4: restore the count afterward.** A client created with `maxRetries: 0` does not retry a 429 or a 5xx response either. Remove the option from production code that should keep the default of two retries.